**Q: Our app is mostly used on phones. My understanding is that the design-handoff skill's interaction checklist only deals with clicks and hovers, so touch gestures get left out. True?**

That's mistaken: gestures are on the list. The `design-handoff` skill from the design plugin in Anthropic's anthropics/knowledge-work-plugins repository names four things under interaction specifications for a developer handoff. They are click/tap behavior, hover states, transitions and animations, and gesture support. For gesture support it gives swipe, pinch and long-press as the examples. For transitions and animations it asks for the duration and the easing, so developers receive the timing of a motion along with its description.